**A spreadsheet goes in, a report comes out**

An agent on a self-hosted Claude Managed Agents server is asked to read a spreadsheet and write a report. The spreadsheet has to arrive in the session somehow, and the finished report has to be collected afterward. Two routes serve both the delivery and the pickup. One is the working directory of the sandbox that the session uses. The other is the Files API.